Priya runs IT communications at a logistics firm on Claude Enterprise. She has learned that chat and Cowork are merging, and she was about to draft every employee message from a blank page. The Claude Enterprise end-user rollout kit on Claude Academy covers that work. It gives Claude Enterprise admins what they need to tell employees about unified Claude, the experience that joins chat and Cowork, and to roll it out in stages. Priya copies any piece, fills in bracketed blanks such as [date] and [Your name], and sends it under her own name.

She should confirm one thing first. Unified Claude isn't yet available for organizations using zero data retention for Claude Code, the HIPAA-ready configuration, or customer-managed encryption keys. The kit doesn't apply to an organization in any of those three groups.